**Step 4 of the prompt eval workflow: the grader**

A grader is the part of a prompt evaluation workflow that judges the quality of Claude's responses. In step 4 of the workflow taught in Claude Academy's Claude with Amazon Bedrock course, each question-answer pair, meaning a test question together with the response Claude gave to it, is fed into the grader. The grader evaluates the response and assigns a score, typically on a scale from 1 to 10.